**Worked example: rounding figures for a pitch deck**

Suppose a spreadsheet supplies six figures for an investment banking deck, and Claude is populating the template with the pitch-deck skill from the Pitch Agent plugin in Anthropic's financial-services repository. The skill offers typical rounding conventions, which are to be adjusted to the magnitude of the values and the template's style. Its own sample numbers work out as follows.

| Input | Value type | Convention | Shown on the slide |
|---|---|---|---|
| 18.5 | Market size of $10bn or more | Nearest $1bn | $19bn |
| 2.3 | Market size under $10bn | Nearest $0.5bn or $0.1bn | $2.5bn |
| 14.9-22.1 | Size range | Match the precision of the sources | $15-22bn |
| 16.4% | CAGR (compound annual growth rate) | Whole percent or 0.5% | 16% or 16.5% |
| 21.4% | Market share | Nearest 5%, or match the source data | 20% |
| 9.69 | Multiple | One decimal | 9.7x |

One principle governs the table: rounding should not materially change the figure. Smaller values therefore need finer precision, and a market under $10bn is rounded in smaller steps than a larger one.

The growth rate has two acceptable forms, which matters once it appears on more than one slide. If 16.5% is chosen for one slide, another slide showing that metric cannot say 16%, because the skill tells Claude to use identical figures, formatting and terminology wherever the same data recurs. Should the metric later be updated on one slide, every other occurrence is updated too, and Claude cross-references the slides during validation to catch mismatches.

The template population workflow closes with Phase 5, Final Verification, where Claude runs through the Final Quality Checklist before delivering the deck.